Lesson assets, quizzes, summaries and transcripts each have a tool named after them: `get-lessons-assets`, `get-lessons-quiz`, `get-lessons-summary` and `get-lessons-transcript`. Keywords have two, `get-keywords` and `get-keyword-graph`, while misconceptions and prior knowledge have `get-misconception-graph` and `get-prior-knowledge-graph`. These eight tools are part of the Oak National Academy connector, listed in the Claude marketplace for England's national curriculum.